A bot that transcribes, translates or records a Zoom meeting, analyses sentiment, monitors compliance, or otherwise processes audio and video streams as they happen needs live media as well as meeting details. For these jobs the partner-built Zoom plugin for Claude (in anthropics/knowledge-work-plugins) chains its skills as `zoom-rest-api` → `rtms`. The plugin's guide "Retrieve Meeting Details and Subscribe to Events" calls this combination Pattern 4: REST API + RTMS (Bot-Based Real-Time Media + Events).